`betas` is the parameter to use for sending betas in the Anthropic PHP SDK. It is available on beta methods and is the route to choose instead of placing an `anthropic-beta` header in `extraHeaders`, the `RequestOptions::with()` option for extra HTTP headers. A related rule covers `extraQueryParams`, the option for extra query parameters: each query parameter should be set in one place, either there or as a documented parameter, and never in both.